After two months away from a freight-tracking project, Devon returns to the scripts that summarize shipment delays through the Claude API. He remembers signing in to the `ant` CLI, Claude Platform's command-line tool, several times under different names, but he has forgotten which names he chose. He considers guessing until a command stops failing.

Those names are profiles: the CLI stores each sign-in under one. The command for listing them is `ant profile list`, one of the `ant profile` subcommands that inspect and edit profile state directly.

```bash
ant profile list
```

Guessing is a poor substitute, because with the latest version of `ant`, API requests fail when `--profile` names a profile that doesn't exist. Once the list gives Devon the name he needs, for example `other-ws`, he can use it for a single command:

```bash
ant --profile other-ws models list
```